Port forwarding has a pair of tools, `port_forward` and `stop_port_forward`, in one Kubernetes plugin for Claude. Six more tools there also fall outside the kubectl-prefixed group and the Helm chart group: `exec_in_pod`, `node_management`, `explain_resource`, `list_api_resources`, `ping` and `cleanup`. All eight are provided by the Kubernetes MCP Server, which the Claude plugin marketplace on claude.com lists as a server for interacting with clusters via kubectl.